Electronic shelf labels in a hardware store hold a fixed number of characters, and the developer's script chops off whatever Claude Opus 5.6 writes past that point. The model can go slightly over a word or character limit, so a few labels end mid-word.

Because this limit is strict, Anthropic's sample system prompt text fits. It is meant only for strict limits:

```text
When you're given a maximum word or character count, by the user or in these instructions, aim for about 70% of it, because your replies come out longer than you estimate. When you edit the user's own text or write a piece for a form or application, stay just under the limit instead. A limit given with one request covers only that reply, and one set for the whole conversation holds for later replies until the user asks for something longer. Go over a limit rather than leave out safety information.
```

In Anthropic's testing, nearly all replies stayed within the limit, and most were about 20 percent under it. Claude Opus 5.6 can still exceed the limit to include safety information, so the script should keep its length check.